# Worked example: reading Claude Code's status screens

Priya, on a Team plan, updates to Claude Code 2.1.330 (November 20, 2026), which follows 2.1.329 (November 19, 2026).

She opens a project in the VS Code extension and declines the trust prompt by mistake. A line added in 2.1.329 appears above the message box, and its Review trust action brings the prompt back with no window reload. Later, a command prints Malayalam text that looks out of order. The cause is another 2.1.329 change: the extension's command output shows hidden characters and control sequences other than plain colors as symbols, which can also disturb Persian, Khmer, Lao and Sinhala text.

In a terminal session, a remote HTTP MCP server refuses her connection. Its page in `/mcp` has a "Server message" row, new in 2.1.329, that carries the server's JSON-RPC error message. She also checks `/status`, where the "Marketplace auto-update" row from the same release names managed marketplaces that get no automatic updates and explains why.

The footer shows a single background number. Since 2.1.329, that figure and the `/tasks` header count shells, monitors, MCP calls, agents, workflows and scheduled tasks together. Inside `/tasks` she finds a `/loop` wakeup, one of the entry types that release added along with scheduled tasks, the goal and the conversation's forks. She presses x, confirms, and it stops.

Finally she starts `/ultrareview`. Less of her monthly spend limit remains than a review usually costs, so the cost confirmation states the amount left, an improvement that 2.1.330 made for Team and Enterprise plans.